**Answering a slow tool call immediately in TypeScript (Claude Messages API)**

To let Claude keep working while a build or test run takes minutes, a TypeScript application replies at once with a tool result marked as running and delivers the outcome later. This feature is called async tools. The marker is `status: "running"`, set on an `Anthropic.ToolResultBlockParam`.

Claude also needs a way to pause until news arrives, so the tool list, typed `Anthropic.ToolUnion[]`, includes this declaration with a 600-second cap:

```typescript
{ type: "wait_20261101", name: "wait", max_wait_seconds: 600 }
```

Ten retries help the loop outlast a short API overload, and the TypeScript SDK option for that is `maxRetries`, as in `new Anthropic({ maxRetries: 10 })`.